**Our PostgreSQL sits outside the cluster, so uninstalling Managed Agents can't cost us anything there. We just point a new install at it later, correct?**

The database survives, but the values you need to use it again don't. Uninstalling self-hosted Claude Managed Agents from Kubernetes deletes the `cma` and `cma-server` namespaces, and their Secrets go too. Before you start, copy three things out of the `cma-server-db` and `cma-server-keys` Secrets:

- The database password
- The encryption key
- Any earlier keys held in `CMA_STORE__CREDENTIALS_ENCRYPTION_KEYS_RETIRING`

If you can't find Secrets by those names, open your server values file. With `earlierNames: true` set, the two Secrets use their earlier object names, so look them up under those names.